An ordinary left-button click in a browser may be meant for a known pixel position in the viewport, or for a specific page element identified by reference. The Claude beta Messages API covers both cases with one browser toolset action, which accepts either a viewport coordinate or an element reference as the place to click. That action is named `left_click`, with `BetaBrowserLeftClickInput` as the type of its input.